GitHub issues and GitHub discussions are the two support channels for Model Context Protocol (MCP) problems:

* Issues: https://github.com/modelcontextprotocol/modelcontextprotocol/issues
* Discussions: https://github.com/modelcontextprotocol/modelcontextprotocol/discussions

A request for help should provide log excerpts, configuration files, steps to reproduce the problem, and environment details. Both channels belong to the `modelcontextprotocol/modelcontextprotocol` repository.